# Troubleshooting: decks, skills and scheduled tasks in Claude for sales work

**A teammate's comment on a Claude Slides deck got no response from Claude.**
People with edit access can leave a comment asking Claude to change a slide. If nothing happens, copy the comment into the chat where the deck was built. The teammate can also edit the slide directly.

**The deck contains an error.**
Stay in the chat that produced it, tell Claude what is wrong, and ask it to correct the deck. A price or commitment to a customer remains your own decision.

**You can't save your deck request as a skill.**
A skill is a saved set of instructions for one task. Normally you ask in the deck's chat, for example "Save the way we built this deck as a skill named territory-review," list its steps, and save it when Claude finishes. If skills are off for you, keep your first message and reuse it.

**Claude didn't propose a schedule.**
The usual path to a scheduled task is to describe the task and its frequency, review Claude's proposal, and click Schedule. Without a proposal, open Scheduled, click New task, then click Create with Claude.

**A scheduled run is waiting, or it finished without using a tool.**
A connector gives Claude access to a tool such as your calendar, email or CRM. When a connector tool needs your approval during a run, the run may wait for your answer or finish without that tool. Scheduled tasks have their own approval mode, and a new one may be set to act without asking, so open the task and check its mode.